A two-person team runs a podcast show-notes agent on self-hosted Claude Managed Agents with Docker Compose. Preparing to roll back, they search their `.env` for anything about deleting old session files, find nothing, and conclude that nothing expires.

A missing line doesn't mean no deletion. Idle cleanup, which removes a session's `/workspace` files after a period of inactivity, has a default limit of 7 days. It should be off for every rollback.

First, they write down any `CMA_SANDBOX_WORKSPACE_KEEP` value in the new release's `.env`. Then they put this line in both the old and the new `.env`, adding it where it's absent:

```bash
CMA_SANDBOX_WORKSPACE_KEEP=0
```

They don't need to check whether the old release supports the feature, because the line is safe on a release without idle cleanup. Changing both files keeps cleanup off whichever release starts.